Dana writes the Python backend for a fitness-coaching service that gyms offer to members. It calls Claude Opus 5.5 on Claude in Amazon Bedrock (`bedrock-mantle`), and she was about to patch request bodies by hand to record which gym each call is for.

The latest SDK client for `bedrock-mantle` does that work. She passes a user profile ID, which attributes the request to an end customer, as the `user_profile_id` argument:

```python
from anthropic import AnthropicBedrockMantle

client = AnthropicBedrockMantle(aws_region="us-east-1")

message = client.messages.create(
    model="anthropic.claude-opus-5-5",
    max_tokens=1024,
    messages=[{"role": "user", "content": "Hello, Claude"}],
    user_profile_id="uprof_011CZkZCu8hGbp5mYRQgUmz9",
)

print(message)
```

`AnthropicBedrockMantle` writes the ID into a top-level field of the request body. Placement matters because Amazon Bedrock doesn't read the `anthropic-user-profile-id` header. Before sending IDs, Dana's AWS account must be linked to the organization that creates the user profiles.